SEP-2076, titled "Agent Skills as a First-Class MCP Primitive", is the Model Context Protocol (MCP) proposal whose discussion gave rise to the Skills Over MCP Working Group. It raised open questions about whether the existing MCP primitives suffice for agent skills (rich, structured instructions for agent workflows) or what conventions should be standardized. It appears as pull request 2076 in the modelcontextprotocol/modelcontextprotocol GitHub repository.